# Worked example: filling out a vendor application with Claude in Chrome

Priya handles operations and regularly completes vendor applications on other companies' websites, copying details from her company info document. She has a paid Claude plan and the Claude in Chrome extension.

**Choosing the tool.** The job means filling forms, clicking buttons and navigating one particular site, and it follows the same steps each time. Acting on specific websites and repeating well-defined workflows are both things Claude in Chrome is suited to, as are targeted tasks that rely on the user's logins or permissions.

**Arranging the tabs.** Priya opens the application in one tab and the company info document in another, and keeps both in the same tab group. Claude can see and work across all tabs within a group, so it can take details from the document and enter them in the form.

**Writing the prompt.** She wants to see the answers before anything is sent, so she builds a review step into the request:

```text
Fill out this vendor application using information from our company info document. Pause before submitting for my review
```

The second sentence keeps the consequential step, submission, waiting on her check.

**Expecting prompts from Claude.** Separately from her own instruction, Claude in Chrome always asks permission for certain actions no matter what settings she uses.

**Making it repeatable.** After a successful run, Priya asks Claude to save the workflow as a skill to follow next time. For the next application she types /, selects it, and the workflow starts. A colleague who still has the classic side panel would save the same workflow as a shortcut instead.